A graduate student has entered a week-long coding competition and feels she is already behind because she has not typed any code by the end of day one. Paula Vásquez-Henríquez faced that pressure and held off anyway. She took third place in Anthropic's Built with Opus 4.7 Claude Code hackathon with Maieutic, an IDE that keeps a student's editor locked until the student has described the program in enough detail. She applied the same rule, "specify before you build," to herself and spent two days on the design spec and the technical spec before writing a single line of code. "Those two days of spec felt slow at the time, there's real pressure in a hackathon to start shipping immediately, but they were what let the rest of the week move fast," she says.